A dentist belongs to an investing club, and one member proposes that twenty of them pool their money into a newly formed entity that would buy into Anthropic's next fundraising on everyone's behalf. The organizer says a similar entity already holds shares from an earlier round.

The structure being pitched is a special purpose vehicle, or SPV. Anthropic does not permit SPVs to acquire its stock, and any transfer of shares to an SPV is void under Anthropic's transfer restrictions. The ban applies in both directions in time: offers to invest in Anthropic's past financing rounds through an SPV are prohibited, and so are offers to invest in future rounds that way. The organizer's earlier-round example is therefore no reassurance, and the dentist should treat the proposal as invalid.